An accountant matching cash to a bank statement, tying a general ledger (GL) account to its subledger, squaring balances between related entities, or finding and sorting the items that explain a difference is doing the work that one skill in Anthropic's finance plugin was written for. That skill is `reconciliation`, in the GitHub repository anthropics/knowledge-work-plugins. Beyond those four tasks, it addresses aging analysis of reconciling items and their escalation. It supports the workflow without offering financial advice, and sign-off should follow review by qualified financial professionals.